An IT administrator at a publishing house is asked to switch one team's Workspace to 30 days of retention. The company's Claude API organization uses zero data retention, he holds the Admin role, and the Workspace isn't the default one. On his first attempt he clicked "Save", closed the dialog that appeared, and nothing changed.

Data retention turns on only after the terms in that dialog are accepted. The full sequence in the Claude Console is:

1. Log in to the Claude Console.
2. Open the **Data retention** page at platform.claude.com/settings/privacy.
3. Pick the Workspace from the dropdown menu at the top of the page.
4. Select "Standard data retention (30-day retention)" and click "Save."
5. Review and accept the terms in the confirmation dialog.

Besides Admins, Owners and Primary Owners can also carry out these steps.